`api_key` is the Python client argument that authenticates to Claude Platform on AWS with an API key instead of SigV4 request signing. The key comes from the AWS Console.

```python
from anthropic import AnthropicAWS

client = AnthropicAWS(api_key="YOUR_KEY", aws_region="us-west-2")
```

The equivalents are `apiKey` in TypeScript and PHP, `APIKey` in Go, `.apiKey()` in Java, `AwsClientOptions.ApiKey` in C#, and `Auth::ApiKey` in Rust. Setting the `ANTHROPIC_AWS_API_KEY` environment variable is the other way to provide the key.